The signing secret of a Claude Managed Agents webhook endpoint is the key used to verify the HMAC signature on each delivery. It is 32 bytes and begins with the prefix `whsec_`. The Console shows it a single time, when the endpoint is created, so it has to be copied and stored at that moment.